Claude pulls inventory figures without trouble when Wei asks in `#store-ops`. That evening he asks the same thing in a private one-to-one message with Claude in Slack and finds that the inventory system is out of reach. He suspects an outage.

The two conversations use different access in Claude Tag. A channel session uses the Claude Tag connectors that apply to its channel, which are services an Owner or a Claude Tag admin added with credentials belonging to the agent identity. A one-to-one DM uses Wei's own account instead.

For the admin-provided inventory connector, Wei should ask in `#store-ops`, where it applies. In the DM, the tools that apply are his personal connectors, the ones he added to his own claude.ai account under **Customize > Connectors**.